A software intake process that lists only MSI or EXE packages needs a check before Claude Desktop is rolled out to Windows devices for Claude for Government, because the app arrives in neither format. Packagers will find no vendor-specific switches to record, and deployment through a management system shows no prompts. Both properties come from the format that the intake process has to accept, which is MSIX.